**`Goal ended by its own stop rule`**

`Goal ended by its own stop rule` is a Claude Code terminal message. It means that a goal set with `/goal` reached a limit or exit written into its own condition, for example `or stop after 20 turns`. The message isn't proof that the task is done, since the work may be unfinished. Read the reason printed under it to learn what remains. To have Claude carry on, set the goal again with a new limit.